**`claude -p` with `stream-json` output for inspecting tool inputs**

Running `claude -p` in your shell with `--output-format stream-json --verbose` shows the parameter names and values that Claude sends to a tool in Claude Code. Give it a prompt that calls for the tool you care about. The command below asks for a subagent on Opus, which Claude starts with the Agent tool. In the output, locate the `tool_use` block whose `name` is `Agent`; its `input` holds the names and values to use in a parameter permission rule.

```bash
claude -p "Use a subagent on Opus to list the test files" --output-format stream-json --verbose
```